The Teaching AI Fluency completion badge on Claude Academy can be used in two ways after it is earned. A learner can view it in their account, and can share it by means of a verifiable link. Both become available once the learner passes the course's final quiz with a score of 80% or higher.